AI governance teams sit along a spectrum, with full compliance mode for AI-specific regimes at one end and a primary focus on enterprise customers' contract commitments at the other. To calibrate, Anthropic's ai-governance-legal plugin has users place themselves on it during setup. Customer-driven obligations also get their own prompt, which checks whether enterprise customers demand AI disclosures, impact assessments or AI-specific terms in a DPA (data processing agreement). Both questions come from the regulatory footprint part of the plugin's cold-start-interview skill, found in the claude-for-legal repository.